A support engineer writes Zoom SDK upgrade plans for many customers and wants them all to read alike. The Zoom plugin's SDK Upgrade Workflow, in the anthropics/knowledge-work-plugins repository, supplies a Markdown output template for one product/platform:

```markdown
## Upgrade Plan: <product/platform>

- Current: <x.y.z>
- Target: <a.b.c or latest>
- Source feed: <rss_url>

### Hop 1: <x.y.z -> x.y+1.z>
- Release notes:
  - <url>
- Breaking/deprecations:
  - <item>
- Required changes:
  - <item>
- Validation:
  - <item>

### Hop 2: <...>
...

## Deprecated -> Replacement Map
- <old> -> <new>

## Risks
- <risk>

## Rollback
- <rollback step>
```

He fills in the current version, the target and the RSS feed from Zoom's changelog at the top. Each hop, a planned jump between versions, then gets its release notes, breaking changes or deprecations, required changes and validation. The plan closes with a map from deprecated items to their replacements, followed by risks and rollback steps.